**Getting started: a Rust utility for organization administration**

This guide prepares a Rust project to call the Claude Admin API, the part of the platform that manages members, workspaces, API keys and rate-limit reports. It needs a Rust SDK release from August 26, 2026 or later and a credential, such as an Admin API key (`sk-ant-admin...`) in `ANTHROPIC_API_KEY`, which the default client reads automatically.

**Step 1. Enable the feature.** Admin API support comes with the crate's `admin` feature, so request it when adding the dependency:

```sh
cargo add anthropic --features admin
```

**Step 2. Build the call.** Each level of the accessor is a method with parentheses, and the parameters go in a `UserListParams` value:

```rust
client.beta().organization().users().list(UserListParams::new().limit(10))
```

**Step 3. Decide how to finish it.** Applying `.await` to that expression returns a single page of members. The code compiles and runs, and on a small test organization the result can look complete. A utility that needs every member applies `.auto_pager()`, which continues through the remaining pages. Rust shares this trap with two other SDKs: `.data` in Ruby and `->getItems()` in PHP also expose one page only, and their full-traversal counterparts are `.auto_paging_each` and `->pagingEachItem()` (PHP 0.55.0+).

**Step 4. Treat rate-limit reports as lists.** The organization rate-limit list (`rate_limits`) and the per-workspace one (`workspaces.rate_limits`) read like one-shot reports, but both have been paginated since launch. One response can leave entries out, so the utility pages through them as it does for members.